Quantium's development lifecycle had become spec-driven rather than waterfall, said Justin Spratt, Executive, AI Partnerships at the Australian AI and data analytics company. He made the remark in a Q&A with Anthropic while describing where Claude was deployed across the firm. Spratt attributed the shift directly to how Quantium's engineers work with Claude day to day.